Working with an organization's processes from an AI assistant is covered by nine tool names in one Claude marketplace plugin. Three names mention the hierarchy (`get_process_hierarchy`, `query_process_hierarchy`, `get_hierarchy_node_details`), two mention details of a process (`get_process_details`, `query_process_details`), and two mention observations (`get_process_observations`, `get_observation_citation`). The remaining pair is `search_processes` and `get_recent_process_changes`. All nine belong to the Within plugin.